Should a model ID gain a prefix or an `@` date separator once requests run through a Google Cloud project? On the Anthropic-operated offering, the answer is no to both. Whatever string names a model on the Claude API names it here as well, so a configuration file that holds `claude-sonnet-5-6` or `claude-opus-5-6` stays as written. This rule applies to Claude Models on Google Cloud (Anthropic managed), which is distinct from Google-operated Vertex AI.